**Connect a Google Cloud identity** is the button in the **Cloud roles** section of Claude Tag's Federated agent access page. It opens a card titled **Set the workload identity provider to accept these values**. Copy the **Issuer** and **Subject prefix** rows, then click **Cancel**, since the identity is connected only after Google Cloud is set up. The **JWKS URL** row isn't needed, because Google reads the keys from the issuer. The card also has a **Tenant ID for tokens** row with your organization ID and an **Attribute condition** row with the prefix form of the condition, which admits every agent in your organization.